**Q: Does Claude Code ever clear out old files under `~/.claude`, like backups and shell snapshots?**

It does, through a retention sweep governed by `cleanupPeriodDays`. Claude Code 2.1.117 extended that sweep so that it also covers three more directories:

- `~/.claude/tasks/`
- `~/.claude/shell-snapshots/`
- `~/.claude/backups/`

The sweep already existed before that version, and these three locations were added to what it handles. From 2.1.117 onward, the contents of the tasks, shell-snapshots and backups folders fall under the `cleanupPeriodDays` retention period, so both of the folders you mentioned are included.